**Q: Was there one moment that convinced OpusClip to commit to Claude Code?**

According to Anthropic's case study, the decision tipped when the team started feeding call transcripts into Claude Code. It surfaced a conversation with a customer who had tried to upgrade their plan six times in two weeks but kept getting routed incorrectly by OpusClip's support chatbot, an issue that had gone undetected. That customer signed a $20K annual plan the same day. Once OpusClip fixed the routing issue, the channel generated more than $200K in additional pipeline. The $20K figure is that single deal, and the $200K+ is the pipeline that followed the fix.